An in-house litigator takes over a colleague's witness two days before questioning and needs to see quickly who the person is and why the company is deposing him.

Outlines written by the `/deposition-prep` skill, in the litigation-legal plugin of Anthropic's claude-for-legal repository, put that information in six fields at the top:

- **Date:** the deposition date.
- **Witness role:** title and relationship to the case.
- **Witness posture:** adverse, friendly, neutral, or 30(b)(6) (a corporate representative) or state equivalent.
- **Applicable deposition rules.**
- **Why we're taking this depo:** the goal, in one sentence.
- **Theory connection:** how this witness fits the case theory.

Posture deserves a close look because it drives question form. The skill uses closed, leading questions for an adverse witness, open questions for a friendly one, and a mix for a neutral third party.